**Troubleshooting Claude data exports: missing button or dead link**

**There is no export option in the mobile app.**
Exports can't be run from Claude for iOS or Android. Switch to the Claude web app or Claude Desktop, open Settings > Privacy, and click "Export data".

**A Team or Enterprise member doesn't see "Export data".**
On these plans, members can export their own chats only when the organization has the "Allow members to export their own data" setting turned on. An Owner or Primary Owner controls it. Ask an owner whether the setting is on.

**The Primary Owner doesn't see "Export data" in personal settings.**
This is expected. Primary Owners of a Team or Enterprise organization don't get that button in their personal settings. Their export covers the whole organization's data and is started from Organization settings > Data and privacy.

**The emailed download link no longer works.**
A link lasts 24 hours from when it's created and may be good for a single use only. Repeat the export to receive a fresh link, then download the file as soon as it arrives.

**The link came because a personal account closed, and it has expired or won't open.**
Repeating the export isn't possible in this case. Contact Support soon, because once the account's data is deleted, the export can't be sent again. An owner of your organization may need to reach out on your behalf.